**Accretion/dilution in Claude's Investment Banking plugin: is that what Merger Model is for?**

That is correct. Merger Model is the use of the Investment Banking plugin for Claude that runs accretion/dilution analysis on acquisitions. On the Claude marketplace listing, its sample prompt reads: "Run an accretion/dilution analysis for a $5B all-stock acquisition". The example specifies the deal size, $5B, and the form of payment, all stock. Merger models are one of the things the listing says the plugin builds for investment banking workflows, along with deal materials, strip profiles and pitch decks, and financial analysis is one of the areas its tools cover.